**Quick knitting answers, then one tricky resize**

Knitters mostly ask a pattern app small things, such as what an abbreviation means, so its Claude Sonnet 5.5 session runs at `low` effort, the setting that governs how much the model thinks. Now and then someone wants a cabled sweater recalculated for a different yarn, and the developer wants deeper thinking for that turn alone.

Per-message effort, a beta feature on Claude Platform, handles this in two steps:

1. Add a change to `high` before the user's hard message.
2. Add a change back to `low` once Claude has answered.

Skipping the second step leaves all later turns at `high`, because a change holds until another replaces it. The prompt cache survives these changes, which isn't true of editing the top-level `effort` value. The session must use adaptive thinking: with the `between_tools` thinking setting, these changes return a 400 error.